Before animated Slack GIFs can be built in Python with Anthropic's GIF toolkit, three packages have to be installed. Running `pip install pillow imageio numpy` adds them in one step. That command, covering pillow, imageio and numpy, is the full dependency list stated by the slack-gif-creator skill in the anthropics/skills repository.